**Confirming that a Claude Code channel event was delivered**

A developer who needs to know that an event got through to Claude has to build that check into the channel server, since channel notifications receive no acknowledgment from Claude Code. A channel (research preview) is an MCP server that pushes events into a session. The approach has two parts. First, the server tracks event state on its own side. Second, it offers Claude an MCP tool to call with a status report, which is the channel's reply tool.